A developer's data-pipeline assistant lets Claude read very long SQL migration files, and she wants control over how much text comes back when a large file is opened. Her integration uses `text_editor_20250429`, a version of the Claude API text editor tool for viewing and editing files.

Moving to `text_editor_20250728`, released July 28, 2025, gives her that control. The update fixes some issues and adds an optional `max_characters` parameter, which controls truncation when viewing large files. In every other respect it is identical to `text_editor_20250429`. Only `text_editor_20250728` and later versions accept `max_characters`.

With the Python SDK:

```python
client = anthropic.Anthropic()

response = client.messages.create(
    model="claude-opus-5-6",
    max_tokens=1024,
    tools=[
        {
            "type": "text_editor_20250728",
            "name": "str_replace_based_edit_tool",
            "max_characters": 10000,
        }
    ],
    messages=[
        {"role": "user", "content": "Check migrations/orders.sql for syntax errors."}
    ],
)
```